**Do I need to paste Microsoft's signing keys into the Anthropic issuer?**

*I assumed I'd have to supply the keys for Entra myself. We also just acquired a company with its own Entra tenant, and its AKS pods will call the Claude API too.*

No pasting is needed. Microsoft Entra publishes an OIDC discovery document at the tenant-specific issuer URL, so the Anthropic federation issuer uses discovery mode, set through `jwks`:

```json
{
  "name": "azure-prod-tenant",
  "issuer_url": "https://login.microsoftonline.com/<TENANT_ID>/v2.0",
  "jwks": { "type": "discovery" },
  "max_jwt_lifetime_seconds": 7500
}
```

The acquired company's tenant can't share this record. Every Entra tenant that you federate needs an issuer record of its own, so create a second one with that tenant's ID in `issuer_url` and the same `"jwks": { "type": "discovery" }` setting.